**A command-line request for the project list**

Fetching projects from a shell can be done with one curl command that carries a version header and a bearer token:

```bash
curl https://api.anthropic.com/v1/compliance/apps/projects \
    -H 'anthropic-version: 2026-10-21' \
    -H "Authorization: Bearer $ANTHROPIC_COMPLIANCE_API_KEY"
```

No `x-api-key` header appears here, as that string header is optional for this operation, whereas `anthropic-version` is included with the string value `2026-10-21`. The request goes to the List projects endpoint of Anthropic's Compliance API, `GET /v1/compliance/apps/projects`.